**A sweeper loop that can be deleted**

After watching an agent spread a service-history review over many helpers, a developer at an elevator maintenance firm adds a timer that archives every helper that looks finished. The logs fill with 400 responses.

Those helpers are session threads. In Claude Managed Agents (beta), the server creates them as needed for a workflow run, the background execution of a program that the agent wrote to run many agents. The server also archives a run's threads, so the client has nothing to clean up.

When a client tries to archive one of these threads while the run is open, whether running or idle, the request returns 400 with `error.details.error_code: "workflow_run_open"`. The one exception is a thread that the server has already archived. The fix is to remove the timer. Archived threads remain in the session's thread list with the status `terminated`.